Publishing an automated review to GitHub in the anthropics/claude-cookbooks workflow takes three pieces: the PR number, the review text, and one flag stating the outcome. The call begins `gh pr review $ARGUMENTS --body "YOUR_REVIEW_BODY"`, in which `$ARGUMENTS` carries the number and `--body` carries the text. It ends with one of `--approve`, `--request-changes` or `--comment`. That call makes up Step 4, "Post the review", of the `review-pr-ci` command.